# Adding browser use to an agent that already controls a desktop

An application built on Claude's computer use tool can gain the browser use tool without removing anything. These steps assume a model that supports `browser_toolset_20260801`, such as `claude-sonnet-5-5`, called through the Messages API.

1. **Append one entry.** The browser toolset sits in the same `tools` array as custom tools, other Anthropic-provided tools, and whichever computer use tool version the model accepts. A second browser toolset entry isn't allowed in the request.

2. **Rename any tool called `browser`.** No other entry may carry that name. Overlaps with member names are fine: a custom tool or computer toolset member can also be called `screenshot`, because `toolset_name` separates the calls, with `"browser"` marking browser ones.

3. **Describe what the executor supports.** The executor is the code that performs browser calls. In `configs`, mention only members whose defaults should change, since the rest keep theirs. An executor with console reads, but with no low-level pointer or key-hold control, declares:

```json
{
  "type": "browser_toolset_20260801",
  "configs": {
    "read_console": { "enabled": true },
    "left_mouse_down": { "enabled": false },
    "left_mouse_up": { "enabled": false },
    "hold_key": { "enabled": false }
  }
}
```

4. **Keep a fallback for withheld members.** `left_mouse_down`, `left_mouse_up`, and `hold_key` are now absent from the definition sent to Claude. Absence doesn't rule out a call that names one of them, so the executor answers any such call with an error result.

5. **Keep two coordinate systems apart.** The tools operate independently. A browser coordinate is measured in viewport pixels, whereas a computer coordinate is measured in pixels of the desktop screenshot, so each call's coordinates go to the handler for its own toolset.